Five models separate one Microsoft Foundry option from the other when the goal is valid thinking in turns kept after the API summarizes a conversation's older messages. Claude Opus 5.6, both Mythos models (Claude Mythos 5.1 and 5.2), and both Fable models (Claude Fable 5.1 and 5.2) are not on the Azure-hosted list for the compaction and preserved thinking beta. A Foundry developer who wants any of them for this Messages API feature uses Microsoft Foundry (hosted on Anthropic).